Dev's Claude Code session can no longer reach his issue tracker's tools, and a colleague's session has lost its database tools. Both sets of tools come from MCP servers, which supply tools to Claude Code, but the two messages call for different fixes.

Dev sees:

```
MCP server "<name>" is disabled — re-enable it via /mcp to use its tools
```

His server is switched off. He runs the `/mcp` command in Claude Code, re-enables the server, and its tools become usable again.

His colleague sees:

```
MCP server "<name>" has stopped. Call one of its tools or reconnect it.
```

That server has stopped, which is a separate state from disabled. She has two options: call one of that server's tools, or reconnect the server.